A team member who opens the User profiles page in the Claude Console and finds no link status or **Unlink** action should check their role, because only members with the Admin role get them. With that role, each customer profile in Claude Platform OAuth linked billing (beta) shows its state. A profile that has never been linked reads **Not linked**. One that had a connection that is now over reads **Unlinked**, and one with a connection still active reads **Linked**.